**Greenfield TypeScript project, no constraints. How does Anthropic suggest defining tools for the tool runner, and is there a dependency to check?**

Anthropic recommends `betaZodTool()`. It produces type-safe tool definitions with Zod validation for the tool runner, the beta SDK helper that runs the tool-calling loop with Claude for you. The dependency to check is Zod itself, which must be version 3.25.0 or higher, so an older pinned release needs upgrading first.

```typescript
import { betaZodTool } from "@anthropic-ai/sdk/helpers/beta/zod";
import { z } from "zod";

const greetTool = betaZodTool({
  name: "greet",
  description: "Greet a person by name",
  inputSchema: z.object({ name: z.string().describe("Who to greet") }),
  run: async (input) => `Hello, ${input.name}`
});
```

The TypeScript SDK also has `betaTool()` for JSON Schema definitions without Zod, but it doesn't validate Claude's input at runtime.